Someone holding a CSV or TSV export who wants a chart, an analysis script or a predictive model can upload the file to a Claude conversation and describe the goal in plain language. Claude handles the data science by running code: it processes the data file, produces Python scripts, saves visualizations as images (PNG, for example) and builds machine learning models. The feature behind this work is called code execution and file creation, and every Claude plan, from Free through Enterprise, includes it on web, desktop and mobile.